**Our Claude apps gateway already serves the Claude Code CLI. Will Claude Desktop just work with it too?**

Not automatically, because Claude Desktop support in the Claude apps gateway is opt-in. An administrator has to opt the user's gateway policy in by adding a `desktop` key to it. The gateway server must also run Claude Code v2.1.203 or later, since the gateway ships inside the `claude` binary.

On the client side, set `bootstrapUrl` in Claude Desktop's managed configuration to `<listen.public_url>/user/bootstrap`. Claude Desktop then signs the developer in through the gateway's identity provider and fetches its configuration from the gateway. Someone who uses both the CLI and Claude Desktop signs in to each one separately.